**Drops that follow the key, not the harness**

A contractor replays a client's recorded Claude API conversation with the contractor's own key and watches the `thinking` blocks get dropped with no diagnosis. Blaming the client's history handling would be a mistake: a capture from another organization loses its blocks undiagnosed, and that result teaches nothing about the code being examined. The preserved-thinking test becomes meaningful when rerun with a key from the organization that produced the capture.